A training company generates very long course manuals overnight, gluing together several responses because Claude Opus 4.5 has a maximum output of 64K tokens. A higher ceiling exists on the Message Batches API. With this beta header, certain models support up to 300k output tokens:

```
output-300k-2026-03-24
```

The supported models are Claude Opus 5.5, Claude Opus 5, Claude Sonnet 5.5, Claude Sonnet 5, Claude Haiku 5.5, Claude Opus 4.8, Claude Opus 4.7, Claude Opus 4.6 and Claude Sonnet 4.6. Claude Opus 4.5 is absent from that list, as is its recommended replacement, Claude Opus 5.6. The developer needs three things together: a listed model, a request sent through the Message Batches API, and the beta header. On the synchronous Messages API, Claude Haiku 5.5 has a 128K output limit.